A finance controller's team asks Claude for spreadsheet formulas inside Excel and for email drafts inside Outlook, while the research group works in Claude Science. The company has a Claude Enterprise plan, and the security lead asks her whether that work can be seen alongside ordinary chats.

It can, in beta. For Claude Enterprise, the Claude Compliance API gives access to session content from the Claude for Microsoft 365 add-ins (Excel, Word, PowerPoint and Outlook) and from Claude Science. The content includes prompts and responses. From the Microsoft 365 add-ins it also includes drafted emails, formulas and document text.

The security lead gets there by asking the Primary Owner to enable the Compliance API in Organization settings > API, which only the Primary Owner can do. With an access key created, the instance is connected to a supported security platform.